**Claude can't use the terminal in the Code tab**

Ingrid builds mapping tools for a geological survey. A colleague in another organization has Claude open terminal tabs and run commands in them inside Claude Desktop's Code tab, but Claude does none of this for her. She copies each command into the terminal by hand.

The capability is controlled by **Terminal panel tools**, a Claude for Government setting that release 2026.10.07.1 added under Integrations. It lets Claude run commands in the Code tab's Terminal panel and open, list or stop its tabs. The setting shipped on by default, and it is off while Shell commands is off.

Ingrid's admin has two things to check: whether **Terminal panel tools** was turned off, and whether Shell commands is off. In the second case the terminal tools stay off for as long as Shell commands does.